**Is ib-check-deck in the Pitch Agent plugin basically a proofreader for wording?**

Wording is only part of it. The Claude marketplace listing describes ib-check-deck as an "Investment banking presentation quality checker" that reviews a pitch deck or a client-ready presentation. The first review item it lists is number consistency across slides, that is, whether figures agree from one slide to another. Second comes data-narrative alignment, or whether the story on the slides matches the data shown. Language polish appears third. Two of those three checks therefore concern the numbers in the deck and how they are presented, and one concerns the prose.